**The per-conversation sandbox in unified Claude**

The sandbox in the unified Claude experience, the Claude Enterprise merger of Chat and Cowork, is an isolated cloud environment where Claude runs code and works with files. Each conversation that needs one gets its own virtual machine, managed by Anthropic. After a few minutes idle, the virtual machine stops, and its disk is saved as an encrypted snapshot.